Microsoft Purview sensitivity labels (MIP labels) can be the only basis for a file verdict in Inference hooks, the Claude Enterprise feature that holds checked items until an organization's AI security server answers allow or deny. File checks are in beta. For each covered upload, the server gets a file frame, the message that describes the file, and it can decide from the labels reported there. The **Send file content** switch is off by default, and in that state the frame carries none of the file's bytes or text.